**Three time bucket widths**

Three widths are defined for time buckets in the beta organization Analytics API on the Claude platform. Written as strings, they are `"1m"`, `"1h"` and `"1d"`. A developer checking which width strings the API defines will find all three, and only those three, under the type named `BetaAnalyticsTimeBucketWidth`.

```
"1d"
"1h"
"1m"
```